**Q: I'm putting a chatbot on top of our database. I assumed an LLM could only manage simple one-table lookups. Is Claude worth trying for anything harder?**

That assumption is too narrow. Text to SQL, the task of turning natural language questions into structured SQL queries, reaches beyond simple lookups. According to the Claude Cookbook guide "Text to SQL with Claude", large language models (LLMs) such as Claude can generate complex SQL queries that involve multiple joins, subqueries and aggregations, the kind of query that can be time-consuming for a person to write.

Your chatbot also matches another benefit that the guide names, integration: Text to SQL enables more intuitive interfaces for database interactions in applications and chatbots. Your users ask in their own words, and Claude produces the SQL behind the conversation.